**My lead described the EFS maintenance role as read-only housekeeping. Is that accurate?**

It does more than read. With Enterprise Frontier Safeguards (EFS, in beta) customer-owned storage on Amazon S3, the IAM role named `anthropic-efs-<RoleDigest>-maintenance` can read and write objects under `slab/`, `media/` and `slab-manifest/`, and it can add delete markers to them. It lists those three prefixes plus `inventory/`, and it can list unfinished multipart uploads anywhere in the bucket. On the bucket's KMS key it has `kms:GenerateDataKey` and `kms:Decrypt`.

Its firm limit concerns versions: the `maintenance` role never removes an object version. (`RoleDigest` in the name is the 20-character value specific to your setup.)